A rep scanning a list of prospects before a campaign notices that a contact he remembers from the account is missing, and he wonders whether he could add her another way. One possible reason is that she opted out. According to the contact-actions skill in the partner-built Common Room plugin for Claude, contacts who have opted out are left out of every audience. An audience is the set of contacts a run acts on. Because of this, opted-out contacts don't appear in the previews Claude shows before a run. Switching to a different action won't reach them either: they can't be enrolled in a sequence, added to a call list, or exported to the CRM. If her opt-out is the cause, none of the skill's actions will include her.